**Usage help or a normal reply instead of a routine list**

Asking Claude Tag in Slack for a channel's routines sometimes yields something other than the list of standing work. Usage instructions mean that a single word followed the command and it wasn't a channel mention or channel ID. A conversational answer means that at least two words were added, as in `@Claude !scheduled for today`, so Claude read the message as a regular prompt. For the list itself, send `!scheduled` alone or with just a channel mention or ID.